**Q: "Environment worker" keeps coming up in Claude Managed Agents setup notes. Is that a server Anthropic spins up for me?**

No, you run it. In Claude Managed Agents (beta), an environment of type `self_hosted` acts as a work queue, and the environment worker is a process on your own infrastructure that serves that queue. Each time you create a session that targets the environment, Anthropic enqueues the session as a work item, and a worker claims it. Anthropic keeps running the agent itself, while your worker handles the tool execution. If no worker is connected when a session is created, the session stays queued rather than failing, and it waits there until a worker claims it.